Noor's company has three internal applications that connect to the same sales-data server. Each app team wrote its own generic instructions for Claude, none of which mention what the server can actually do, and each copy gets edited separately.

Defining the instructions as prompts on the Model Context Protocol (MCP) server addresses both problems. MCP prompts are pre-written instruction templates that clients, the applications connected to the server, can use. They bring specialization: Noor can tailor a prompt to the server's specific domain and capabilities, such as naming the tool Claude should use for a given step. They also bring reusability, since multiple client applications can use the same well-crafted prompts. She writes the sales-analysis prompt once in the server, using the `@mcp.prompt` decorator in Python, and all three applications can draw on it.